**How a client would run subtasks of a deployment task in MCP**

A deployment with ID `deploy-123` needed a build (`build-456`) and tests (`test-789`). The client learned of both from the `childTasks` array returned when it polled the parent with `tasks/get`. It then launched each one, linking it to the parent through `_meta`, as in this pseudocode:

```text
tools/call "run_tests"
  _meta: {taskId: "test-789", parentTaskId: "deploy-123"}
```

Each child was polled with `tasks/get`, and `tasks/result` on the parent came only once its status read `completed`. This flow was the future-work nested task example in SEP-1686, the historical Model Context Protocol (MCP) tasks proposal created 2025-10-20; the current specification takes precedence.